Consider a conversation on the Claude API in which the first question prompts several lookups and the user then asks a follow-up that needs no new search. The follow-up turn still counts the earlier results as input tokens. The first turn counted them as well, while Claude continued searching. This accounting is how the web search tool treats its results: as input tokens during a multi-search turn and in the conversation turns that come after it.